An immunologist has just received raw sequencing files from two projects: individual cells from treated and untreated samples, and DNA she wants searched for mutations. A gene-knockout screen is planned next, and a colleague wants an evolutionary tree. She asks whether one tool can cover it all.

Claude Science lists each of these among the "Analyze" use cases in Anthropic's product guide. For the cells, it covers single-cell RNA-seq clustering, marker identification and treatment-response analysis. For the DNA, it handles genomics from FASTQ, the raw sequencing read format, through alignment, QC (quality control) and variant calling. The planned screen falls under CRISPR screen design and analysis, and her colleague's tree falls under phylogenetic and evolutionary analysis. The guide says Claude Science runs such work as end-to-end pipelines with kernels that persist.